**Reference: where thinking can be turned off on Claude Platform**

Turning off thinking makes a Claude model answer without reasoning first. Availability depends on the API, the platform and the model.

**API.** Only the Messages API offers the option, through `thinking.type`. Managed Agents keeps thinking on at all times, and the lever there is a lower effort setting on the agent's model.

**Platforms.** The feature is stable on all of these:

- Claude API
- Amazon Bedrock
- Amazon Bedrock (bedrock-runtime)
- Claude Platform on AWS
- Claude Models on Google Cloud (Anthropic managed)
- Claude Models on Google Cloud (Google managed)
- Microsoft Foundry

**Data retention.** The feature is eligible for zero data retention, and restrictions apply to Covered Models.

**Models.** Ten model IDs are supported:

- `claude-opus-5`
- `claude-opus-4-8`
- `claude-opus-4-7`
- `claude-opus-4-6`
- `claude-opus-4-5-20251101`
- `claude-sonnet-5-5`
- `claude-sonnet-5`
- `claude-sonnet-4-6`
- `claude-haiku-5-5`
- `claude-haiku-4-5-20251001`

**Values on three models.** These rules are the same on every platform above.

| Model | `thinking.type` | Effort | Behavior |
| --- | --- | --- | --- |
| Claude Opus 5 | `"disabled"` | `high` or lower | No thinking anywhere in the turn; only text and tool calls are returned |
| Claude Haiku 5.5 | `"disabled"` | `high` or lower | No thinking anywhere in the turn; only text and tool calls are returned |
| Claude Sonnet 5.5 | `"between_tools"` | `high` or lower | No up-front thinking; progress updates arrive as thinking blocks; text only when the request has no tools |